A developer at a logistics startup is building an assistant that tidies shipment log folders by running shell commands. She wants to know which version string to send and whether a special header is involved.

The fit is Claude's bash tool, a client tool: Claude names a command, and her application executes it and reports the output. She should declare it as `bash_20250124`, the current version, which works without any beta header. All current Claude models accept it, as does every model going back to the retired Claude Sonnet 3.7. It is the recommended version for any new integration.

With the Python SDK, her request looks like this:

```python
client = anthropic.Anthropic()

response = client.messages.create(
    model="claude-opus-5-6",
    max_tokens=1024,
    tools=[{"type": "bash_20250124", "name": "bash"}],
    messages=[{"role": "user", "content": "List the log files in this directory."}],
)
```